**How to prepare a team for Claude Models on Google Cloud (Anthropic managed)**

Claude Models on Google Cloud (Anthropic managed) is the offering, generally available since October 22, 2026, through which Google Cloud customers use Claude Platform features in a service that Anthropic operates. These steps cover discounts, credentials, billing, and tooling.

**Step 1: Settle any existing discount first.** If your organization already has a discount, Anthropic advises contacting your Anthropic or Google Cloud account executive before getting started, to ensure that the discount is applied correctly. The order matters because discounts cannot be applied retroactively to usage.

**Step 2: Plan access around your current credentials.** The offering works with existing Google Cloud IAM (Identity and Access Management) credentials. Your team can therefore stay within the tools and permissions that it already manages.

**Step 3: Tell whoever handles the bills where Claude will appear.** Charges arrive through a single Google Cloud invoice. Claude usage also draws down your existing Google Cloud commitment.

**Step 4: Get to know the Claude Console.** Access to the Console comes with the Anthropic managed offering. It is Anthropic's development environment for observing and managing agents with Claude, and its tools let you:

- write prompts and configure agents;
- run those agents on hosted environments;
- monitor usage and costs;
- manage access and security per workspace.

**Step 5: Open the offering.** With the discount conversation finished, open Claude Models on Google Cloud (Anthropic managed) or begin with its documentation.